A user profile on Claude Platform identifies an end customer on requests and carries their zero data retention (ZDR) eligibility mark. The profile used for an end customer shouldn't change. When a replacement is unavoidable, the limit is one change in any 30-day period. The order also matters: mark the new user profile as eligible first, and only then begin sending its ID on that end customer's requests.